Placeholder keys in the Compliance API's daily Security posture check come in two forms. A placeholder is a stand-in for what the stored activities or the endpoint's response lacks. For row 10 of the decision table, where the response shows an attestation with no matching stored activity, the key is the control plus `attested_at`. The control alone is the key for row 9 (an accepted-risk activity, `attestation` `null`, and `status` `passed`, `matches_profile`, or `exceeds_baseline`), row 11 (a missing `control_failed` attestation), and row 15 (an attestation most likely cleared).